Rosa keeps the books for a small bakery chain and has written a little program on her laptop so that Claude can read invoices from her cloud accounting service. The service makes users sign in through a browser, and she wonders why a colleague keeps telling her to host the program online when running it locally is less work.

Her colleague's advice matches the auth reference of the `build-mcp-server` skill, part of the mcp-server-dev plugin in Anthropic's claude-plugins-official GitHub repository. It says that auth is the reason most people end up needing a remote MCP server even when a local one would be simpler. OAuth, the browser sign-in flow that Rosa's service uses, involves redirects, token storage and token refresh. All three work cleanly when there is a real hosted endpoint to redirect back to, and a remote server supplies that endpoint.